Claude Platform OAuth is the Beta Service that Linked billing apps belong to. Anthropic provides it as prerelease software under your agreement with Anthropic, such as the Commercial Terms of Service, and under the Service Specific Terms. During the beta its endpoints, parameters and behavior can change, and it might not be suitable for production use.